An inventory export might arrive as CSV, JSON, XML or an Excel workbook ending in .xlsx or .xls, perhaps with notes in a .md or .txt file and a helper script in .py or .js. Every one of those can be uploaded for Claude to work on in a sandbox. The first four are the supported data formats of the Claude API's code execution tool, and the rest count as supported text files.